**Who could use Claude's Research feature on launch day?**

At launch on April 15, 2025, Research was in early beta and limited by both plan and country. It was open to Max, Team and Enterprise plans in the United States, Japan and Brazil. Eligible users turned it on by toggling the Research setting in chat. One naming detail matters when reading that plan list: an editor's note on Anthropic's post, "Claude takes research to new places", says that mentions of Max from before October 30, 2026 include what are now the Max and Ultra plans.